# How to Tie Out an LP Statement with nav-tieout

These steps follow the nav-tieout skill in the statement-auditor plugin of Anthropic's anthropics/financial-services repository. LP stands for limited partner, NAV for net asset value, and P&L for profit and loss.

**1. Gather the two inputs.** The skill works from a generated LP statement and the period's NAV pack, which is accessed via the nav MCP (Model Context Protocol) connection. The task is an independent recomputation of the LP's capital account, followed by a line-by-line comparison.

**2. Pull the figures from the NAV pack.** The skill directs Claude to take each input from the pack: the LP commitment percentage, the fund-level P&L components, the fee and expense totals, and the waterfall outputs.

**3. Roll the capital account forward.**
- Start with beginning capital, which is the prior statement's ending capital.
- Add contributions, meaning capital calls paid this period.
- Subtract distributions, counting both cash and in-kind.
- Add the allocated net income or loss.
- Subtract the carried interest allocation, but only if it crystallized this period.
- The result is ending capital.

**4. Compare every line.** Each line on the statement is set against its recomputed value, with a tolerance of `0.01`.

**5. Explain each mismatch.** Claude notes which input drives the difference. The skill's illustration is an allocated P&L line that differs because the statement used one ownership percentage while the NAV pack showed another after a transfer.